**Sending a token or per-user header in Claude Desktop on 3P**

Suppose each user of Claude Desktop on 3P (third-party mode) must send a different header value, or a token, with model requests. The plain-configuration key `inferenceCustomHeaders` is the wrong tool for that, as it is meant for routing and tenant headers only. The value should come from the credential helper script, whose output includes a `headers` field:

```json
{"token": "...", "headers": {"Name": "Value"}}
```

A header from this output wins over a conflicting one in `inferenceCustomHeaders`. The script itself is configured through the key `inferenceCredentialHelper`.